**Q: Three grader agents in my Claude Managed Agents workflow run write scores to disk. Can they peek at each other's?**

They can. In Managed Agents (beta), every thread of a dynamic workflow run shares the session's container and files. A thread has its own conversation context, but it doesn't get its own filesystem, so a score file written by one grader is visible to the other two.

If the graders are meant to judge independently, their prompts have to keep them away from each other's files. Check the prompts that the workflow wrote for them. For an agent that the workflow defined, the `system` on the thread's `agent` shows its prompt without a paid turn.